One faulty item must not halt a bulk job in the sample shop from Anthropic's claude-cookbooks repository. If a shipping batch contains an unknown order id, the id is reported and the batch does not fail. If an import meets a bad row, which includes any row with too many or too few fields, it takes nothing from that row, gives the line number and the reason, and continues. Both requirements are written in the `RULES.md` of tinyshop.